Sitting down to write her first workflow file for an AI assistant on GitHub, a freelance developer named Ingrid wonders how many settings she has to learn before she can start.

Claude Code Action offers what its README calls simplified configuration. It has two unified inputs, `prompt` and `claude_args`, which are described as providing "clean, powerful configuration aligned with Claude Code SDK." Those two names are where Ingrid should begin, and their alignment with the Claude Code SDK means that the action's configuration follows that SDK. For details on input parameters and workflow configuration she can read the Usage Guide in the anthropics/claude-code-action repository, and the Configuration document there covers advanced settings.